`trade-study-report`, a skill in the Claude for Manufacturing plugin, tells Claude to print every document it produces in the reply, in full. A copy may also be saved to a file, as Word or Excel and never as `.txt`, but a file that replaces the reply is not allowed. The stated reason is that the person reads the reply, so a document that exists only on disk has been neither seen nor checked.